"Confirm Integration Surface" is the first check in the Video SDK Linux 5-Minute Preflight Runbook, which belongs to the Zoom plugin in Anthropic's knowledge-work-plugins repository. It asks the developer to confirm that the integration is a Video SDK custom session flow for Linux and not Meeting SDK. It also asks for verification that UI and state are driven by session events, not meeting semantics. For wrapper platforms, the check adds a requirement: JS/native bridge synchronization checks.